Hana, a marketing writer, keeps Claude Desktop open all week. One afternoon a card reading **Relaunch Claude Desktop** appears in her sidebar, and she wonders whether she can ignore it until her draft is finished.

Her company serves Claude Desktop's configuration from a Claude apps gateway, and an administrator has changed the policy. Some settings, such as `skillCreationEnabled`, cannot apply while the app is running, so Claude Desktop shows the card and keeps the previous configuration until she restarts. She can keep working for now, but not indefinitely. After 24 hours by default, Claude Desktop shows a restart dialog and then restarts on its own after 2 minutes of inactivity. Her administrator may have shortened that 24-hour period with `relaunchEnforcementHours`, so restarting at a convenient break lets Hana choose the timing herself.